**A parent organization's key: project versus project tag**

A parent organization's key is treated differently for each dimension in the Usage and Cost Analytics API's beta reports by project and project tag.

| Group or filter by | Result with the parent's key |
| --- | --- |
| Project tag | `400`; use each child organization's Analytics API key instead |
| Project | `400` when an organization that the request reads doesn't have access to project tags |

The project tag failure comes from the key itself. The project failure depends on which organizations the request reads.